**Suppose one reply contains an `AskUserQuestion` call followed by several other tool calls. I assumed they all queue up and run after the user answers. Is that how it works?**

Not as of Claude Agent SDK for TypeScript 0.3.345, which changed the handling of tool calls written after `AskUserQuestion` in the same reply. Two rules apply. Before the question is answered, only read-only tools start. Once it is answered, any of those calls that have not started get a skipped result.

So a call that isn't read-only and follows `AskUserQuestion` in the same reply does not start while the question is open, and it comes back as skipped after the answer. Your app should expect skipped results for such calls.